Among the measures that reduce Claude API spend, one is singled out to be left running for good. It saves money, gives up no output quality, and belongs with the first changes a project makes, alongside token hygiene, loop hygiene and batch processing. That always-on lever is prompt caching, classed as a free win because the saving is not paid for with intelligence.